Every number printed in a tear sheet has to trace back to a saved file, not to something said earlier in the conversation. That requirement applies to the S&P Global plugin's tear-sheet skill in anthropics/financial-services, which generates company profiles as Word documents. Whatever the MCP tools retrieve from S&P Capital IQ gets written into structured working files first, and document generation comes afterward. The skill calls this requirement its Intermediate File Rule.